Most integrations create and continue their conversations under a single Claude API account, and they have nothing to change here. The exception is a system such as an evaluation pipeline that archives Claude Haiku 5.5 transcripts and later reruns them under another account. It should send every archived conversation through the account that originally generated it. The reason is the account restriction on Claude Haiku 5.5 thinking blocks, which work only in their originating account or in an account linked to it.